A biostatistics graduate student helping on a pain study worries that the scores will come out badly skewed, which could undermine the planned models. She wants the protocol to say in advance how that gets detected and handled.

The statistical plan in Anthropic's clinical-trial-protocol skill (anthropics/life-sciences) covers this under Assumptions in Section 9.4.1. It pairs each model assumption with a check. Normality is examined with the Shapiro-Wilk test and Q-Q plots. Homogeneity of variance is examined with Levene's test. Proportional hazards, which matters for the Cox regression used with time-to-event endpoints, is examined with Schoenfeld residuals.

The plan also names the fallback: if assumptions are violated, transformations or nonparametric tests are used. For the skewed pain scores, the student would run Shapiro-Wilk, look at the Q-Q plots, and turn to a transformation or a nonparametric test if normality fails.